**Comparison: `switch`, `none` and `close` in the privacy-legal matter-workspace skill**

Anthropic's claude-for-legal repository contains the privacy-legal plugin, whose matter-workspace skill offers three ways to leave the matter currently in use. All three act on files under `~/.claude/plugins/config/claude-for-legal/privacy-legal/`. In that directory, `CLAUDE.md` is the practice-level profile, `matters/<slug>/` holds an open matter, and `matters/_archived/<slug>/` holds a closed one that is readable but not active. A slug is the matter's short name.

| Subcommand | What it changes | Where the matter's folder ends up |
|---|---|---|
| `switch <slug>` | It updates the `Active matter:` line in the practice-level `CLAUDE.md`. | The folder stays in `matters/<slug>/`. |
| `none` | It sets that line to `none — practice-level context only`. | The folder stays in `matters/<slug>/`. |
| `close <slug>` | It logs the close date in `history.md` and moves the folder. | The folder goes to `matters/_archived/<slug>/`. |

Both `switch` and `none` are edits to a single line. That line sits under `## Matter workspaces` and alone determines which matter is active, since the skill keeps no separate state file. By contrast, `close` relocates files, and it never deletes them, because closed matters have to remain readable for retention and conflicts purposes.

Some rules are common to all three. The skill instructs Claude to show the user what changed and to confirm before writing. It bars reading across matters unless `Cross-matter context` is `on` in the practice-level `CLAUDE.md`. And when `Enabled` is `✗`, the skill does not run: Claude explains, without an error, that workspaces are off, as expected for in-house users. It points anyone who works across multiple clients to `/privacy-legal:cold-start-interview --redo` to select a private-practice setting.